**I set `keybindingFlavor` to `"classic"` in Claude Code and nothing changed. Wrong file?**

The file isn't the problem, since the key can go in any settings file: user, project, local, or managed. `keybindingFlavor` has been deprecated since Claude Code v2.1.261 and has no effect. The prompt's word-editing keys now always follow readline conventions, as in Bash, whichever value you set.

The key is a string, either `"classic"` or `"readline"`, and it's unset by default. Claude Code still accepts it, so a settings file that contains `keybindingFlavor` stays valid. You can leave the line in place, but on v2.1.261 or later it won't alter how the word-editing keys behave.